**`validate_tool_output`: cases that fail**

`validate_tool_output`, a method of the Rust tutorial client for the Model Context Protocol (MCP), returns an error in two situations involving a successful result from a tool that declares an `outputSchema`. The first is a result with no `structured_content` at all. The second is structured content that the tool's compiled `jsonschema` validator rejects. Results with `is_error` set are exempt from both checks.

```rust
let Some(structured) = &result.structured_content else {
    bail!("Tool {name} declares an output schema but returned no structured content");
};
if let Err(error) = validator.validate(structured) {
    bail!("Structured content from tool {name} does not match its output schema: {error}");
}
```